Zoom refinement is step B.3 of Approach B (Visual Estimation) in the pdf skill's FORMS.md, from the anthropics/skills repository, and it is labeled "CRITICAL for accuracy". For each field on the form, Claude is told to crop a region of the page image around the estimated position, so that the coordinates can be refined precisely. The crop is made with ImageMagick. If the `magick` command isn't available, FORMS.md says to try `convert` with the same arguments.

```bash
magick <page_image> -crop <width>x<height>+<x>+<y> +repage <crop_output.png>
```